Every thread of a certain server-side job in Claude Managed Agents (beta) is open to reading, and its progress can be tracked by phase. The job executes in the background as a single unit, driving many agents and combining their results. Those agents are either chosen from a list the developer supplies or defined by the job's own program, which the session's agent wrote. The program is a workflow, and its execution is a workflow run.